An engineer at a small logistics firm has been asked whether the sample code for controlling a remote desktop with Claude can go straight into their product. He opens the Computer Toolset Quickstart in Anthropic's anthropics/claude-quickstarts repository and finds the example driver, `vnc_computer.py` in Python and `vnc-computer.ts` in TypeScript.

A driver is the code that carries out the model's desktop calls. This one is a subclass of the Anthropic SDK's abstract computer toolset and runs to a few hundred lines. It drives one desktop over VNC, speaking raw RFB, the protocol behind VNC, and it implements ten of the tools in `computer_toolset_20260801`. The README is direct about its purpose: "It shows the interface. It is not production code." He can study it to learn how a driver plugs into the SDK, but the answer to his manager is no.